**Q: We reuse the same logos, deck styles and type rules in everything. How do I get Claude Design to follow them without explaining them each time?**

Turn that recurring work into a design system, a reusable set of components and brand choices that Claude builds from. Bring in your brand files and assets, such as logos, slide decks, screenshots, typography specs and anything else you reuse. They can arrive as raw uploads, design files, or a GitHub repo. Claude analyzes them and generates the design system, and you can keep more than one. From then on, Claude builds with your components, checks its output against the system, and corrects it before you see it. Anthropic product designer Nate Parrott described this workflow in his July 24, 2026 article on Claude Design.